A user who wants to publish or unpublish managed content in Salesforce CMS, or to create, update, clone, tag or search it, is served by a dedicated skill in the Cirra AI Salesforce Admin plugin. Managing CMS folders, channels and workspaces (spaces) falls to the same skill. The plugin's listing in the Claude marketplace calls it a Salesforce CMS content expert and gives its name as sf-cms.